**Side by side: replacing the token and replacing the CA certificate of an MCP tunnel**

An MCP tunnel (research preview on Claude Platform) connects Claude to MCP servers in your private network through a tunnel stack, the software that you run there. The stack dials in with a tunnel token, and Anthropic checks inner TLS to your proxy against a registered CA certificate. Both are replaced from the tunnel's detail page in the Claude Console, by someone with the admin role, but the sequences run in opposite directions.

| | Tunnel token | CA certificate |
| --- | --- | --- |
| Where | **Connection** section | **Certificates** section |
| First action | Click **Rotate token** | Click **Add certificate** |
| Old value at that moment | Invalidated | Still active |
| What keeps traffic alive | Established cloudflared connections are not severed | Up to two certificates can be active together |
| Next | Redeploy the stack with the new token | Redeploy the proxy with the new key pair, then confirm traffic flows |
| Last step | Let the old connections drain | Click **Revoke** on the old row |

With the token, invalidation comes first. You fetch the replacement with the eye icon (**Show token**) and move it into the stack's secret store with the copy icon. The organization's Compliance API activity log records the rotation and also each reveal.

With the certificate, retirement comes last. Adding the new one raises the slot count on the section header and puts its fingerprint and expiry in the list, which lets you tell the two rows apart. Revoke only after traffic is confirmed on the new key pair. The old row does not vanish afterward; it remains with a **Revoked** badge.